Two confirmations belong on the checklist ahead of moving retention-dependent production traffic from Amazon Bedrock to Claude Platform on AWS. Is the arrangement active for the organization, and does it cover each model in use? The second question matters because Covered Models, including Claude Opus 5.6, require 30-day data retention unless the organization qualifies to use them under the arrangement. It is opt-in, obtained through the Anthropic account representative, and governed by the first-party Claude API policy. Its name is Zero Data Retention (ZDR).